Between 50 and 200 characters is the recommended size for the brief text explaining a Claude Code plugin's purpose and functionality, and staying below 200 is advised for marketplace display. Anthropic's plugin-dev manifest reference suggests active voice, a mention of key features or benefits, and attention to what the plugin does instead of how. It marks "A plugin that helps you do testing stuff" as a poor example. This text is the `description` string in `plugin.json`.

```json
{
  "description": "Generates comprehensive test suites from code analysis and coverage reports"
}
```